**Three ways to reach a service: comparing skills in Ngrok Agent Skills**

Three skills in the Ngrok Agent Skills plugin for Claude connect outside traffic to a service through ngrok. According to the plugin's marketplace listing, they differ in what they connect and in whether the service becomes public.

**`expose-localhost` makes a local service public.** This skill exposes a local service to the public internet by starting an ngrok tunnel. Protection is optional: it can add OAuth or a WAF (web application firewall) through ngrok's Traffic Policy. It handles HTTP services, and it also handles raw TCP, for which the listing names SSH, RDP and databases.

**`receive-webhooks` keeps the service off the public internet.** A webhook is a request that an outside provider sends to a service when an event occurs. This skill receives inbound webhooks from providers like Stripe, GitHub, Twilio, Slack or Shopify, verifies them, and delivers them to a local or private service. The receiving service is not exposed to the public internet.

**`provision-sandbox-access` works per workload.** With this skill, every sandbox, container, device or tenant gets its own isolated ngrok endpoint. The endpoints are provisioned programmatically at runtime from a control plane.

The sharpest contrast is between the first two. Public exposure is the stated goal of `expose-localhost`, while `receive-webhooks` delivers provider traffic without that exposure. The third skill is set apart by its unit of work, since it provides a separate endpoint for each workload.